An engineering director overseeing six squads finds that some developers examine their changes for security flaws carefully while others skip the step under deadline pressure. He wants a floor that applies to everyone. Anthropic presents the security review GitHub action for Claude Code as the answer to this unevenness. According to Anthropic, the action creates a consistent security review process across an entire team, "ensuring no code reaches production without a baseline security review." The consistency comes from how it runs: once configured, it analyzes every pull request automatically when it is opened, so the review does not depend on whether a given developer remembers to request it. Anthropic calls the result a baseline review, which is the minimum check the director was looking for.